**I'm new to manga and keep finding series with no English edition. Why is so little of it translated?**

Anthropic's case study of Orange, a manga startup that translates with Claude, describes a massive translation bottleneck in the industry. By its figure, only 2% of Japanese manga receives an official translation. Meanwhile, demand keeps growing as anime becomes more popular. The case study attributes the difficulty to the nature of the medium: a manga page combines cultural context, visuals, text and specialized expressions, and handling all of these together makes translation both challenging and time-consuming. Orange uses Claude to automate complex parts of that work for English-language digital releases.